`zoomSdk.authorize()` triggers In-Client OAuth, the authorization flow in which a Zoom App is authorized from within the Zoom client. The zoom-apps-sdk skill of the partner-built Zoom plugin recommends it for the best user experience, because it involves no browser redirect. Web OAuth, the flow that does redirect through a browser, is kept by the skill as a fallback for one case only: the initial install from the Zoom Marketplace.